**When Claude Code picks an older or unavailable model on a cloud provider**

A team running Claude Code on Amazon Bedrock, Microsoft Foundry, Claude Platform on AWS, or Google Cloud's Agent Platform might find that the selected model trails the latest release, or that it hasn't been enabled in their account. Both outcomes are possible if variables like `ANTHROPIC_DEFAULT_SONNET_MODEL` were never set to pin versions. Without pinning, model aliases point to Claude Code's built-in default for that provider.